# How to load test a Claude apps gateway and group gateway requests by prompt

Claude Code 2.1.283 (September 25, 2026) added three features for teams that run a gateway between Claude Code and the model provider. Two are part of the Claude apps gateway config, and one is a header for LLM gateways.

**1. Choose the upstream.** An upstream provider is the service that the gateway forwards requests to. If that service is Amazon Bedrock's Mantle endpoint, use the `mantle` upstream provider, which the Claude apps gateway gained in 2.1.283.

**2. Load test the deployment.** Add the `load_test_mode` block to the Claude apps gateway config. The block is opt-in. While it is in use, the gateway builds and signs each request but does not send it upstream, and clients receive a canned reply. Because nothing reaches the provider, the test exercises the gateway deployment, and the replies tell you nothing about model output.

**3. Group requests by prompt.** Several requests can serve a single user prompt. The same release added `x-claude-code-prompt-id` to the gateway hint headers so that an LLM gateway can group those requests together. This is also opt-in, through an environment variable:

```bash
CLAUDE_CODE_GATEWAY_HINT_HEADERS=1 claude
```

If the gateway never sees `x-claude-code-prompt-id`, confirm that the variable is set to `1` and that the client is on 2.1.283 or later. The installed version is shown by:

```bash
claude --version
```